A support lead at a scheduling-software company has a problem with scattered answers. What her team knows about the product sits in docs, old tickets, chat threads and account notes, and agents tend to quote whichever they find first without saying where it came from.

The customer-research skill addresses this. It belongs to the customer-support plugin in Anthropic's knowledge-work-plugins GitHub repository. The skill directs Claude to carry out multi-source research on a customer question, a product topic or an account-related inquiry. Claude then synthesizes findings from all available sources with clear attribution, so each finding is tied to where it was found, and with confidence scoring, so the reader sees how far to trust the answer. Her team can install the plugin with:

```
claude plugin marketplace add anthropics/knowledge-work-plugins
claude plugin install customer-support@knowledge-work-plugins
```